Cleaning up a tool's schema for Claude Opus 5.6 is best done at the start of a new conversation. Conversations need to be append-only, and altering a tool definition is an edit that the prefix check, run when thinking blocks are sent back, can reject. The cleanup itself is needed because strict tool use and structured outputs answer most keywords that JSON Schema doesn't define with a 400 error. An `anyOf` listing the original schema beside `{"type": "null"}`, as in `{"anyOf": [{"type": "integer"}, {"type": "null"}]}`, takes the place of the keyword `nullable`.